**Programmatic end-state checks: the list**

Programmatic end-state checks are code-based tests run on a disposable workspace after an agent finishes an eval task. Five are typical for a Claude agent that acts on an environment:

- The tests pass.
- The diff applies cleanly.
- The expected files, rows or values are present.
- Nothing off-limits was touched.
- Step and tool-call counts stayed within budget.

Each one examines what the agent left behind or how much it did, not how it described its work.